**Five claims about sign-in connections, checked**

A sign-in connection, in Sign in with Claude, records a lasting link between an OAuth app and a user's Claude account. Each claim below is wrong.

**"Every sign-in creates a connection."** Anthropic makes one only when the user approves offline access, which lets the app keep its access. The tokens from that sign-in and from each refresh then belong to the connection. Without offline access, no connection is made.

**"Any app with a Claude sign-in button has to manage connections."** They matter when the app stores refresh tokens, helps a user who asks whether it is linked to their account, has to end one user's access (after a token leaks, for example), or hits an error on a refresh that worked before. An app that reads a user's details only at sign-in follows the ordinary sign-in flow.

**"An organization that linked the app for billing is a sign-in connection too."** That case is managed as a linked customer instead.

**"The Linked customers list shows who each user is."** Someone with the Admin role can open the app from the OAuth apps page of the Claude Console (platform.claude.com/customers/oauth-apps) and find **Linked customers** on the **Overview** tab. It lists active connections of every type. A sign-in connection shows up with the type `individual`, and the row gives no name for the user.

**"The interface is final."** Signing in with Claude is a Beta Service: prerelease software offered under the developer's agreement with Anthropic, such as the Commercial Terms of Service, together with the Service Specific Terms. During the beta, endpoints, parameters and behavior can change, and the service might not be suitable for production use.